A retail chain that rents dozens of storefronts is about to be acquired. Kwame, its in-house counsel, must find out which landlords have to give permission before the deal can go ahead, and the answer is spread across all of those leases.

CREparser Deal Review, a commercial real estate connector in the Claude marketplace, calls this job a consent sweep. Its listing says it runs consent sweeps across a portfolio to identify which leases need the landlord's consent. Three kinds of transaction are named: an asset sale, a merger and a change of control. Because the sweep works at the level of the portfolio, Kwame's question is asked of the whole set of store leases. What he learns is which of them require the landlord's consent for the transaction his company is planning.